**Listed by Anthropic, yet not eligible**

Imagine a company whose name is on Anthropic's eligibility list but that has never made an agreement directly with you. Under Claude Platform's rules, on the models the eligibility check covers, you can't start that company on zero data retention (ZDR). The same goes for a company that satisfies criteria Anthropic approved in writing but has no such agreement. What's missing in both cases is the direct agreement, which every eligible end customer needs whichever way it qualifies.